A payments accountant handles the same dollar stablecoin on several blockchains. He expects one instruction to collapse all of those transfers into daily summaries and wonders whether that is how it works.

In TRES Finance, it takes more than one rule. An asset class such as USDC can span many asset keys and chains, but each rollup rule, which consolidates repetitive sub-transactions into one entry per interval, targets only one asset key. An example of a key is `ethereum_native`. The asset key is one of four dimensions that define a rule, along with wallet, platform and direction.

The `tres-rollup-rules` skill in the TRES Finance plugin for Claude Code still lets him scope the analysis by class, such as "just stablecoins", but each rule it proposes names a single key.